**Q: What actually marks a call as "async" on the Claude Messages API? I can't find any such field on the `tool_use` block.**

The answer marks it, not the call. When Claude calls your slow tool, reply right away with a `tool_result` block whose `status` is `"running"`. That running result leaves the call open:

```json
{ "type": "tool_result", "tool_use_id": "toolu_01", "content": "Started job 12. The tests are still running.", "status": "running" }
```

Later, when the work is done, send another `tool_result` block with the same `tool_use_id`, this time carrying the outcome. Without `status: "running"`, it is a final result and ends the call:

```json
{ "type": "tool_result", "tool_use_id": "toolu_01", "content": "227 passed, 1 failed: test_login" }
```

The request's `tools` array must also declare the wait tool, which Claude calls when it has nothing else to do or say until a result arrives.